**Refused directory or file names for Claude Code skills and commands**

A refused directory or file name stops a Claude Code skill or custom command from loading. Refusal comes from characters such as `<`, `>`, zero-width spaces or no-break spaces, and the fix is renaming the folder or file so those characters are gone. Plugin skill folders are the exception. For a folder in a plugin's `skills/` directory, or in the `skills` paths of the plugin's manifest, the skill loads anyway and the refused characters become hyphens in its command name, so you type the command with those hyphens.